**Am I right that the Docker Compose example for the Zoom Meeting SDK bot in the Zoom plugin uses host networking and points the container at the host's PulseAudio?**

Right on both counts. The Compose file (version '3.8') in the Meeting SDK Linux reference of the partner-built Zoom plugin, in anthropics/knowledge-work-plugins, defines a single service named `meeting-bot` with `network_mode: host`. For audio, it sets the environment variable `PULSE_SERVER=unix:/run/user/1000/pulse/native` and mounts the host's `/run/user/1000/pulse` directory at the same path inside the container. A second volume mounts the local settings file `./config.txt` to `/app/demo/bin/config.txt`.

```yaml
version: '3.8'
services:
  meeting-bot:
    build: .
    environment:
      - PULSE_SERVER=unix:/run/user/1000/pulse/native
    volumes:
      - ./config.txt:/app/demo/bin/config.txt
      - /run/user/1000/pulse:/run/user/1000/pulse
    network_mode: host
```